Port `443` with only `GET`, `HEAD` and `OPTIONS`, on any path, is what Claude receives when a Claude Tag bundle allows a host and specifies nothing else. Blocking a host starts from the opposite end, matching all methods, all ports and all paths, with fetch tool traffic and plain HTTP left to the environment's network access. Letting a `POST` through an allow rule therefore requires listing it. These are the defaults of `methods`, `ports` and `path_patterns` in a domain entry's `match` object, in the beta Claude Tag API for Claude Enterprise organizations.